**Supporting Agent Skills when the model can't read files**

A model without direct file access cannot open a skill's `SKILL.md` itself, so model-driven loading of Agent Skills needs another route. The agent provides it by registering a tool that takes the name of a skill and hands back the skill's content; `activate_skill` is an example name for it. Agents whose models can read files aren't obliged to add such a tool, though it is useful for them too. The pattern is called dedicated tool activation.